A custom tool whose name starts with `ant__` restricts the updates that its Claude Managed Agents (beta) agent will accept. The only `agents.update()` that such an agent takes is one that sends `tools` containing no `ant__` name. For a developer turning on dynamic workflows, the consequence is that the same update must also rename or remove the tool.